A training manager is planning the rollout of Claude to three hundred employees and has a whole module sketched out on when to use which model. She'd like to know whether other companies found that lesson necessary.

One customer's view came with Anthropic's December 14, 2026 announcement of Auto, the model router for Claude Enterprise that picks Claude Haiku 5.5, Sonnet 5.5 or Opus 5.5 from a chat's first message. Dan Powell, Head of Platform at Tourplan, said: "From a rollout perspective, the new model router takes away a decision we'd otherwise have to train every user on. Staff get the right model for the job without having to think about it." In Powell's account, the router removed model choice from what Tourplan had to teach. For her rollout, an admin must first enable Auto, after which it becomes the default in the picker.